The `cold-start-interview` skill, the setup interview of the litigation-legal plugin in Anthropic's anthropics/claude-for-legal repository, defines its tone as "socratic, not checklist." In practice this governs how gaps are handled. When a user has no articulated risk framework or reporting threshold, the skill tells Claude to name the gap and not rush past it. Claude is then to offer two options: think the question through now, or leave a `[PLACEHOLDER]` marker in the practice profile CLAUDE.md to be filled in later.